Claude Cowork, Anthropic's product for handing off tasks, works on the principle "Say what, not how": the user describes the need and leaves the method to Claude. For web tasks Claude opens browsers, and it takes over the user's screen only when it has to. Each step is shown along the way, including the files it opens, the tools it uses and the choices it makes, so the user can follow from anywhere and redirect it.